**Filters, computer vision and custom output in a Zoom Windows app**

Suppose a Windows application built on the Zoom Video SDK has to apply a video filter or effect, record in a custom format, run computer vision on participants' video, composite streams in its own way, or stream to a non-standard output. According to the Zoom plugin's `video-sdk/windows` skill (anthropics/knowledge-work-plugins), each of these is a reason to work with raw data rather than the Canvas API. The feature to use is the Raw Data Pipe, which passes YUV420 frames to the application and leaves rendering to it.